# Self-test: PHP SDK details for Claude Managed Agents

Cover the answers and try each item first. An agent is a reusable, versioned configuration, a session runs it inside an environment, and all calls sit under `$client->beta`.

**1. Which argument of `$client->beta->agents->update()` is positional?**
The agent ID, which comes first. After it come the named argument `version:`, for example `$agent->version`, and one named argument per field being changed, such as `system:`.

**2. How is the environment argument of `sessions->create()` spelled?**
It is `environmentID:`, with both letters of `ID` capitalized. A minimal call also passes `agent:`, `asyncTools:` and `title:`:

```php
$session = $client->beta->sessions->create(
    agent: ['type' => 'agent', 'id' => $agent->id, 'version' => $agent->version],
    environmentID: $environment->id,
    asyncTools: ['type' => 'enabled'],
    title: 'Quickstart session',
);
```

**3. Name the classes that configure the agent toolset.**
There are five, all in the `Anthropic\Beta\Agents` namespace: `BetaManagedAgentsAgentToolset20260401Params`, `BetaManagedAgentsAgentToolsetDefaultConfigParams`, `BetaManagedAgentsAutoPolicy`, `BetaManagedAgentsWebFetchToolConfigParams` and `BetaManagedAgentsWebSearchToolConfigParams`. Each is built through its static `::with()` method. PHP SDK versions before 1.0.0 require a `type:` argument on most of those calls.

**4. What does archiving an agent need as input?**
Only the agent's ID: `$archived = $client->beta->agents->archive($agent->id);`. The returned object carries the time of archiving in `archivedAt`.

**5. Is `archivedAt` a string?**
No. It is a date-time object, and so is `updatedAt` on an agent version. Format either one for printing:

```php
echo "Archived at: {$archived->archivedAt->format(DateTimeInterface::ATOM)}\n";
```